**`client.Beta.Agents.Archive`**

`client.Beta.Agents.Archive` archives an agent through the beta namespace of Anthropic's Go SDK. It takes a context, the agent ID and a body of type `anthropic.BetaAgentArchiveParams`, calls POST /v1/agents/{agent_id}/archive, and returns `*anthropic.BetaManagedAgentsAgent` with an error. The `client.Beta.Agents` service has no `Delete` method: its methods are `New`, `Get`, `Update`, `List` and `Archive`.

```go
// body: anthropic.BetaAgentArchiveParams
agent, err := client.Beta.Agents.Archive(ctx, agentID, body)
```